Suppose two Claude Managed Agents sessions on a self-hosted environment both attach the same memory store and need to run concurrently. Both would claim an identical directory path, which makes simultaneous mounting on a shared filesystem impossible. The fix is isolation: every session gets a separate filesystem. No extra host is needed for this, because many sandboxes fit on one machine. The arrangement that delivers the isolation without further work is running one sandbox per session. Self-hosted memory store support is in beta.